In-flight conversations, those already under way when a Claude API harness deploys, see any content moved out of `system` or `tools` as an edit. The harness should keep sending them the stored `system` and `tools` bytes and reserve the new bytes for new conversations. Failing that, each running conversation takes one cold cache miss. Where the preserved-thinking check (which ties thinking blocks to their conversation) is enforced, those conversations are also rejected until their thinking blocks are dropped.